**Q: Reviewing a pull request for our Claude Enterprise MCP tunnel's `values.yaml`. It adds a single entry to `networkPolicy.egress.mcpServers`, where we have nothing today. Purely additive, so harmless?**

It isn't purely additive. With the Helm chart's egress policy on, a default rule allows all pods in the release's namespace. The first entry in the top-level value `networkPolicy.egress.mcpServers` ends that default rule. MCP servers that relied on it then need entries of their own, or the proxy can log `upstream connection failed` or `DNS lookup failed` for them. Ask the author to list your other MCP servers in the same change. For a research preview tunnel, this holds on release 3.0.0 or later.